**`replayWebhook(filename)`**

`replayWebhook(filename)` is an async JavaScript function in the testing guide of the Zoom plugin, a partner-built Claude plugin in Anthropic's knowledge-work-plugins repository. It takes the name of a file that holds a previously saved Zoom webhook. The function reads the file with `fs.readFileSync`, parses the contents with `JSON.parse`, and awaits `processWebhook` with the resulting payload.

```javascript
// Replay saved webhook
async function replayWebhook(filename) {
  const payload = JSON.parse(fs.readFileSync(filename));
  await processWebhook(payload);
}
```